Preparing for a quarterly review involves collecting data, and Claude can gather it from a firm's Addepar data. Claude can likewise be asked to go through transactions or to spot trends across clients. All three tasks are described as uses of Addepar MCP, Addepar's connector for investment professionals on the Claude marketplace.